When a GitHub pull request has a failing check, a merge conflict, or review comments waiting for a response, the Claude Ship agent that works on them is PR Steward. It handles feedback from people and from review bots alike, including Claude Ship's own Code Review agent, and pushes commits containing its fixes. One of those fixes can set off a further review. Claude Ship is offered on Team and Enterprise plans, where this agent is in public beta; approving and merging are outside what it is designed to do.